Five minutes ago, Olu stopped his agency's old login service from pushing account changes. The agency has one Claude organization for staff and one Claude Console organization for developers, and he wants to know what to click next.

This is the second step of switching identity providers in an organization that already has single sign-on (SSO), and it applies when SCIM, the provider's automatic user sync, is in use. Olu first waits approximately one hour after disabling SCIM pushes. He then opens the "Identity and access" page on all connected organizations:

- Claude: claude.ai/admin-settings/organization
- Console: platform.claude.com/settings/identity

Under Global SSO Configuration, he sets the provisioning mode to "Invite only." Both of his organizations are connected, so he does this in each. The mode stops SCIM from automatically managing users while leaving them in the organization.